**`/.well-known/oauth-protected-resource` in MCP tunnel sign-in**

`/.well-known/oauth-protected-resource` is the MCP server's metadata document, and by default Claude Enterprise reads OAuth URLs from it and from the authorization server's metadata. For servers behind an MCP tunnel, this default fails in two cases: a private authorization server lists internal hostnames, which is usual, or a public one has a source-IP allowlist that blocks Anthropic's outbound IP addresses. Both cases have the same remedy. Choose Tunnel OAuth configuration (a connector setting holds the URLs) or split metadata (the documents list a browser hostname and a tunnel hostname), and complete only the one you chose.